**Worked example: returning a test result from a custom tool (Managed Agents, Java)**

Suppose a Claude Managed Agents session has a custom tool that runs a project's test suite. A custom tool is executed by your application: the agent emits an `agent.custom_tool_use` event, and your code sends back the outcome through the beta events API of the Anthropic Java SDK. In this example the event's `id` is `sevt_abc123`.

The first step is the permission check. The event carries `evaluated_permission`, which decides whether the tests may start:

- With `ask`, confirm the call first, and run the tests only after that.
- With `deny`, do not run the tests and do not send any reply to the call.

Assume the call is cleared and all 42 tests pass. The application reports this with a custom tool result event:

```java
import com.anthropic.models.beta.sessions.events.BetaManagedAgentsUserCustomToolResultEventParams;
import com.anthropic.models.beta.sessions.events.EventSendParams;

client.beta().sessions().events().send(session.id(), EventSendParams.builder()
    .addEvent(BetaManagedAgentsUserCustomToolResultEventParams.builder()
        .customToolUseId("sevt_abc123")
        .addTextContent("All 42 tests passed.")
        .build())
    .build());
```

The value passed to `customToolUseId` is the `id` of the `agent.custom_tool_use` event, which is how the result is tied to the call that requested it. Both builder classes come from the package `com.anthropic.models.beta.sessions.events`.

To show what the agent writes afterwards, the stream loop tests for agent messages and prints their text blocks:

```java
if (event.isAgentMessage()) {
    event.asAgentMessage().content().forEach(block ->
        block.text().ifPresent(textBlock -> System.out.print(textBlock.text())));
}
```